**Removing text that follows Claude's JSON**

Unwanted text can appear on either side of the JSON in a Claude reply, and the two sides have different remedies. For material that would come after the JSON, the Claude Cookbook's JSON mode recipe, published March 3, 2024, names the stop sequence as the fix. Developers on Claude Opus 5.5, Claude Sonnet 5.5, Claude Fable 5.1 or Claude Haiku 5.5 can use it just as developers on the legacy Claude Haiku 4.5 can, since it is not restricted by model.